**Q: One timeout number is too coarse for me. I want connecting to fail fast while reads and writes get their own limits. Possible with the Claude Python SDK?**

Yes. The `timeout` argument of the Anthropic Python client takes either a float in seconds or an `anthropic.Timeout` object, and the object gives you granular control:

```python
import anthropic

client = anthropic.Anthropic(
    timeout=anthropic.Timeout(60.0, read=5.0, write=10.0, connect=2.0),
)
```

Here `connect` is 2 seconds, `read` is 5 and `write` is 10, alongside a general value of 60.0. Build the object from `anthropic.Timeout` as shown. Since SDK version 1.0 that class is `httpx2.Timeout`, and a `Timeout` from the older `httpx` package is rejected or fails at request time.